**I want a dashboard metric for how often our model switches discard Claude Fable 5.2 reasoning. The requests all succeed, so what do I count?**

Count entries in `input_transformations`. A switch from Claude Fable 5.2 to a model that can't read its thinking blocks raises no error, so error rates won't show anything. Send the `thinking-binding-controls-2026-08-01` beta header, and `input_transformations` lists each thinking block the API dropped. Blocks removed because of a model switch carry this reason:

```text
reason: "model_binding_mismatch"
```

Filter on that value for your metric. It covers router switches, client-side retries, and classifier refusal fallbacks, including moves to Claude Fable 5. The header is a beta feature, so add it to the requests you want to observe.